**If an Anthropic organization has a compliance setting like zero data retention, Claude Code blocks MCP skills on cloud providers automatically, right? So enabling them should be harmless.**

No. When Claude Code runs on a cloud provider such as Amazon Bedrock or Microsoft Foundry, it doesn't check the compliance settings of your Anthropic organization. Those settings won't keep MCP skills, which are skills served by MCP servers, turned off for you there.

The decision belongs to the administrator. Before setting `disableDirectMcpSkills` to `false` in managed settings, which is what turns MCP skills on for cloud provider sessions, decide whether any HIPAA or zero data retention requirements you have allow them. Also confirm that you trust the servers developers add, since Anthropic doesn't scan these skills.